`/eval-builder [question]` is a Claude Code skill with two uses. It can test `/code-review`, the skill that reviews a diff for correctness bugs, on your repository's past bugs and tune `REVIEW.md` from the results. It can also test a Claude Approvals custom classifier. Running it requires a Claude subscription sign-in, Claude Code v2.1.346 or later, and feature-flag fetching.

```
/eval-builder
```